**`model.inference_geo` in `anthropic_beta_bedrock_agent`**

`model.inference_geo` is a read-only string on `anthropic_beta_bedrock_agent`, the resource that the Anthropic Terraform provider uses for a Managed Agents agent on Amazon Bedrock. It gives the geographic region for model inference. When the value is unset, requests fall through to the workspace's `default_inference_geo`. Being read-only, it is not written in the `model` block of a configuration.